**Code review: pull request updating the `querying-pipeline-data` Agent Skill**

The pull request edits `SKILL.md` and one bundled script in a custom Agent Skill that the company's Claude agents use. The Skill's directory is a Git-tracked folder, which gives the team change history, review through pull requests like this one, and a way to roll back. The author also attached the Skill's entry from the company's internal registry, which uses a format that the company chose:

```yaml
name: querying-pipeline-data
purpose: Pull sales pipeline figures for weekly reports
owner: Sales operations team
```

**Comment 1: the registry entry is incomplete.** Purpose and owner are present. A registry entry for an Agent Skill should also record the version currently deployed, the dependencies (MCP servers, packages or external services that the Skill requires) and the evaluation status, meaning the date and results of the last evaluation. Please add all three. The name follows our naming convention, so it can stay.

**Comment 2: the commit is unsigned.** Signed commits in the Skill repository establish provenance. Please sign it.

**Comment 3: "minor change, skip security review" cannot be accepted.** Each update to an Agent Skill is treated as a new deployment and needs a full security review, whatever its size.

**Comment 4: no evaluation results are attached.** The full evaluation suite has to be run before this version is promoted to production. A spot check of one query does not replace it.

**Comment 5: plan for the integrity check.** Once review finishes, compute a checksum of the reviewed Skill. Verify that checksum at deployment time, so that the files we upload are the files we reviewed.

Status: changes requested.